**We've got a live production bug. I figured Ralph Loop would be perfect, since it keeps retrying until something works. Agree?**

The plugin's own guidance says otherwise. The help command of the Ralph Loop plugin for Claude Code, which feeds Claude the same prompt repeatedly until completion, lists debugging production issues among the things Ralph is not good for, and it says to use targeted debugging instead. It names three other poor fits as well: tasks that require human judgment or design decisions, one-shot operations, and tasks whose success criteria are unclear.